Shell text written by a model should never be treated as trusted input. Before executing it, an application confines it to a container, a VM or a restricted user, and bounds it with timeouts and resource limits. Each command gets logged. Anything containing `&&`, `|`, `;`, `` ` `` or `$()` is refused, and only executables on an allowlist may run, since a blocklist of forbidden programs is not enough. These are the security practices for commands that arrive through the Claude API's bash tool, `bash_20250124`.